The head of innovation at a law firm is asked by a partner whether any company uses AI models in products for work on inventions and creative rights. The firm's small engineering group has a parallel question about building software from start to finish.

One Anthropic webinar addresses both fields. "Building Products on Claude Opus 4.7" shows how two companies, Solve Intelligence and Blitzy, use Claude to power AI experiences in their products. The session spans two domains: intellectual property and the full software development lifecycle. Anthropic describes these as "two frontier domains" and presents the webinar as an inside look at how the companies use Claude.

The head of innovation can send the partner and the engineers the same on-demand session on claude.com, where leaders from both companies give live product demos with real workflows.